Facebook, Reddit and TikTok each set targeted marketing cookies on anthropic.com and claude.ai, and Anthropic's Services do not depend on them. Two of these have a 90-day lifespan: TikTok's `_ttclid` and Facebook's `_fbp`. The 1-year pair comes from Reddit and is named `_rdt_uuid` and `_rdt_cid`. The longest-lived of the five, at 2 years, is Facebook's `_fbc`.